"Will it work with all my gear?" is the first thing Priya wants to know. She is an accountant who rides indoors on Zwift with a Wahoo setup, weighs herself on a Withings scale, tracks food in MyFitnessPal and keeps her plan in TrainingPeaks. Checking five apps before deciding on a workout wastes her evenings.

All five appear among the apps that the athletedata plugin connects. Its listing in the Claude marketplace names Garmin, WHOOP, Oura, COROS, Polar, Suunto, Apple Health, Withings, Hevy, intervals.icu, TrainingPeaks, Wahoo, Zwift and MyFitnessPal, and adds "30+ more apps" beyond those. The stated purpose of these connections is to give Claude one place to read a person's training and act on it. Priya can link her accounts through athletedata and put her questions to Claude, which draws on the connected apps.